A production scheduler at a comics imprint plans work one volume at a time, so monthly totals tell him little. What he needs is a per-book figure for how long the machine-generated part of a translation can take.

Anthropic's case study of Orange, a manga startup delivering English-translated digital manga, gives exactly that unit. With Claude, Orange reduced generation time from over 10 hours to under 2 hours per manga volume. The scheduler should read the figure carefully: it is described as generation time, and both ends are bounds, "over 10 hours" before and "under 2 hours" after. At Orange, professionals also polish the dialogue, according to manga artist Yajima, so the reported number speaks to the generation step for one volume at that company.